Before a release, an engineering reviewer named Adaeze has to list what could go wrong with a new feature: her team's Electron app now processes Zoom meeting frames and samples locally with AI.

The Raw Data Pattern page for the Electron Meeting SDK, in the partner-built Zoom plugin of the anthropics/knowledge-work-plugins repository, names three risks of raw data flows. The first is performance overhead if frame handling is not bounded. The second is sensitive data exposure if raw buffers are not protected. The third is version mismatch risk in native addon dependencies.

Adaeze can turn each one into a review question. Is frame handling bounded? Are the raw buffers protected? Do the versions of the native addon dependencies match? The page describes raw data flows as advanced and requiring hardening, and its pattern includes backpressure, buffering, and clean shutdown handling.